The Investment Banking plugin's listing in the Claude marketplace names four example uses: CIM Builder, Strip Profile, Merger Model, and Buyer List. They appear in that order under the words "You can use Investment Banking to:", and each is paired with one sample prompt. CIM, in the first name, stands for Confidential Information Memorandum.